**Rules for progress-update reminders on Claude Sonnet 5.5**

Progress-update reminders are one-turn messages that a harness appends after tool results to ask a quiet Claude Sonnet 5.5 for a status line. Two rules govern them. If the turn stays quiet, stop after two or three reminders, because the model can treat frequent harness text after tool results as a possible prompt injection. Each reminder should also remain in the conversation history on later requests, which keeps the prompt cache and preserved thinking intact.